Court reservations at a tennis club can be made by chatting with Claude, which calls a booking tool with a date, time and court number. One morning the schedule shows an entry with every field blank. The PHP code had passed the streamed tool arguments straight to the booking function.

The Anthropic PHP SDK's `MessageAccumulator`, which builds the final message from stream events, parses tool input as JSON. If the streamed input is not valid JSON, that tool call's input comes back empty in the message returned by `$accumulator->message()`.

The application is therefore responsible for validating input before executing any tool. For the club, the handler confirms that the input is non-empty and that date, time and court are all present, and it skips the booking when they are not.